A business-intelligence analyst built a pie chart of skill usage by department, and the slices add up to more than the company total. He suspects a bug in his join.

The join is probably fine. His data came from the Claude API's Get Skill Usage endpoint (Claude Enterprise plan, `read:analytics` API key), broken out by RBAC group:

```
GET /v1/organizations/analytics/skills?group_by[]=rbac_group_id
```

With this grouping, a user is attributed to every group they held at any point during each covered UTC day. Someone in two groups, or someone who switched groups mid-day, appears under both. The rows are therefore not an exclusive partition, and their sum can exceed organization-level totals. He should take the company figure from an ungrouped request and show the groups side by side rather than as shares of a whole.